`IllegalStateException` is what `build()` throws on an `HttpRequest` builder that has no base URL, in the Claude API Java SDK release for API version `2026-10-21`. In v2, `HttpRequest.builder().method(HttpMethod.GET).build()` returned a request whose `baseUrl()` was `null`. The same chain now fails, and setting a base URL before `.build()` fixes it:

```java
HttpRequest request = HttpRequest.builder()
    .method(HttpMethod.GET)
    .baseUrl("https://api.anthropic.com")
    .build();
```